**Q: Zoom won't validate my chatbot's URL. A colleague thinks I need to send back two tokens rather than only echoing the one Zoom sent. Is she right?**

She is. The Zoom plugin's chatbot setup example (partner-built, in Anthropic's knowledge-work-plugins repository) says that when URL validation fails, you should ensure the endpoint returns both `plainToken` and `encryptedToken`. The first arrives in the payload of Zoom's `endpoint.url_validation` request. The second is a hex HMAC-SHA256 of the first, keyed with `ZOOM_VERIFICATION_TOKEN`, the Team Chat bot's webhook secret token. The sample handler does this:

```javascript
function handleUrlValidation(req, res) {
  const { plainToken } = req.body.payload;

  const encryptedToken = crypto
    .createHmac('sha256', process.env.ZOOM_VERIFICATION_TOKEN)
    .update(plainToken)
    .digest('hex');

  return res.status(200).json({
    plainToken,
    encryptedToken
  });
}
```

Successful validation shows a green checkmark in Zoom Marketplace.